Processing a Claude API response piece by piece as it arrives, before the whole thing is ready, is possible in C# through methods that yield chunks as an `IAsyncEnumerable`. The underlying responses are generally SSE or JSONL. A developer can spot such methods in the Anthropic C# SDK by name: each carries the `Streaming` suffix, whether or not a non-streaming variant exists.